**Q: What's the difference between `external_key_not_found` and `external_key_provider_mismatch`? I hit both while setting keys for a Google project.**

Both are HTTP 400 errors from the Claude API beta endpoint Update Google-Managed Project Data Controls, and both concern an External Key, the key that you reference by an `ekey_...` ID in the `external_key_ids` map of the `cmek` control.

`external_key_not_found` means that your organization has no active External Key with the ID you sent. `external_key_provider_mismatch` means that the External Key is held by a key management service that this endpoint does not take.

Each message names the field at fault. The mismatch message also names the service that the endpoint takes, which tells you what kind of key to supply.